Andy Fang, co-founder and CTO of DoorDash, said in Anthropic's Office Hours interview that there had "really been an inflection point with the latest models of being able to just figure things out." He made the remark in 2026 while describing his experience with the coding agent Claude Code, referring to "the latest models" rather than a version. Fang added that he thinks it is very hard to believe until a person actually forces themselves to play with it.